# Lab exercise: cache a style guide with Claude Opus 5.6 in Ruby

**Goal.** Send a long style guide as the system prompt through the Anthropic Ruby SDK, mark it for prompt caching, and check the result in the response.

**Part 1: mark the block yourself.** Give `system_:` an array of text blocks and put `cache_control`, the cache marker, on the final one. Ordinary hash literals are accepted through the SDK's `OrHash` type alias.

```ruby
message = client.messages.create(
  model: :"claude-opus-5-6",
  max_tokens: 16000,
  system_: [
    { type: "text", text: style_guide, cache_control: { type: "ephemeral" } }
  ],
  messages: [{ role: "user", content: "Edit this paragraph: #{paragraph}" }]
)
```

**Part 2: measure.** Print the two usage fields that verify cache hits, send the request again, and write down both pairs of numbers.

```ruby
puts message.usage.cache_creation_input_tokens
puts message.usage.cache_read_input_tokens
```

**Part 3: ask for one hour.** Change the marker to `cache_control: { type: "ephemeral", ttl: "1h" }`. The added `ttl` key gives the entry a 1-hour time to live.

**Part 4: let placement be automatic.** Remove the marker from the block and pass `cache_control:` as a top-level argument of `messages.create`. It then lands on the last cacheable block of the request, with no choice of block on your side.

**Questions.**

1. *With three blocks in `system_:`, which one carries the marker?* The third, because it is the last.
2. *Which approach lets you pick the exact block?* Manual placement, as in Part 1.
3. *Where do you confirm a hit?* In `message.usage`, using the two fields from Part 2.